**Q: Scopes for collaborators on a Zoom task?**

Zoom's classic OAuth scopes include four for task collaborators, per the scope reference in the Zoom plugin from Anthropic's knowledge-work-plugins repository. Two are read scopes: `tasks_collaborator:read` and `tasks_collaborator:read:admin` each cover the "Get collaborators of a task" API. The other two are write scopes: `tasks_collaborator:write` and `tasks_collaborator:write:admin` each cover "Add collaborators to a task" and "Remove collaborator from task". The descriptions of the `:admin` variants refer to the account's task collaborators, while within each pair the associated APIs are identical.